Three things can be missing for the model that answers after a safety classifier refuses a Claude API request. MCP tool images are omitted silently from the point of takeover. Earlier thinking blocks count only if the new model can read them, and it replies without the rest. The prompt cache built by the first model goes unread, since a cache is tied to one model. Plan for these gaps when sending `fallbacks`, the field for the server-side fallback beta.